The UserTesting plugin has a stated audience on its Claude marketplace page. The listing says it is built for four groups: designers, product managers, marketers, and researchers. It describes them as people "who need real customer understanding at AI speed." The plugin lets such users build and launch tests and access customer insights from within their AI workflow.